A successful API response is no evidence of HIPAA coverage when Claude is operating a browser. Requests that declare `browser_toolset_20260801` are not blocked, even though the feature falls outside HIPAA readiness. The feature in question is the browser use tool on Claude Platform: it is eligible for zero data retention, with restrictions for Covered Models, but it is not HIPAA eligible.